**Q: As long as I'm logged into Claude Code with my claude.ai plan, I can't be billed for API usage, right? There's an old key in my environment, but I figured the login overrides it.**

That assumption is mistaken. With an API key set in the `ANTHROPIC_API_KEY` environment variable, Claude Code usage is charged at API pay-as-you-go rates, and the charges go to the API account that the key belongs to. Being logged in with a claude.ai subscription does not change this. Neither does being logged in with a different Console account: the key's account still pays. To draw on your subscription's included usage, remove the variable from your environment, then confirm the active authentication method with `/status` in Claude Code.